An error page with no redirect is the result of a missing or invalid parameter in a standard authorization request, in signing in with Claude (Beta Service). Since no redirect happens, the app gets nothing back at its redirect URI for that attempt. The correction has to be made in the app's code that builds the request. The same kind of page also appears when the request asks for a scope that isn't allowed for the app.